**Q: In Full Protocol Mode of the clinical-trial-protocol-skill, which step writes which part of the protocol?**

Full Protocol Mode of Anthropic's clinical-trial-protocol-skill runs Steps 0 through 5. Step 0 collects device or drug information, and Step 1 researches similar trials, FDA guidance and published protocols. The writing begins after that:

- Step 2, Protocol Foundation, generates sections 1-6, covering foundation, design and population.
- Step 3, Protocol Intervention, generates sections 7-8, the intervention details.
- Step 4, Protocol Operations, generates sections 9-12, covering assessments, statistics and operations.
- Step 5, Generate Protocol, creates a professional file ready for stakeholder review.

Steps 2 through 4 together produce the twelve protocol sections, and Step 5 yields the final document.